When a person records a statement about a recommended setting or practice that had no such statement before, the Compliance API Activity Feed describes the change in a Security posture activity of type `org_security_control_attestation_updated`. The setting or practice is called a security control, and its name, such as `directory_sync_enabled`, appears in `control`. The statement is called an attestation, and its being recorded where none existed shows up as the value `attested` in the `action` field.